**Cloud Recording: get, list and delete operations**

The Cloud Recording tag of the Zoom Meetings API, as listed in the partner-built Zoom plugin's reference (anthropics/knowledge-work-plugins), includes four operations for reading and removing recordings. `recordingGet` gets a meeting's recordings and `recordingsList` lists all recordings through a user path. `recordingDelete` deletes meeting or webinar recordings, while `recordingDeleteOne` deletes one recording file for a meeting or webinar.

```
GET     /meetings/{meetingId}/recordings                 recordingGet
GET     /users/{userId}/recordings                       recordingsList
DELETE  /meetings/{meetingId}/recordings                 recordingDelete
DELETE  /meetings/{meetingId}/recordings/{recordingId}   recordingDeleteOne
```